**Q: If I pin `credentials.preset` in our Claude Code sandbox policy, are the credential locations fully hidden everywhere?**

Not fully. You lock the key against developer changes by setting it to `"standard"` in managed settings, which requires Claude Code v2.1.341 or later. Two gaps remain. A developer can still open a location that's hidden by default, for instance with a `filesystem.allowRead` entry. And some Claude Desktop sessions ignore the key, so add managed `deny` entries for the locations you want hidden there:

```json
{
  "sandbox": {
    "credentials": {
      "preset": "standard",
      "files": [
        { "path": "~/.aws/credentials", "mode": "deny" }
      ]
    }
  }
}
```